A scraper that pulls transcripts out of an HTML eval report has started returning short codes where a public library's lending policy should be. The report covers the library's Claude-based reading recommendation assistant, whose conversations all include that policy text.

Those codes are references. In the data embedded in a Claude API hillclimb `report.html`, a value of the form `"\u0001S:<key>"` points to an entry in the `strtab` map:

```ts
strtab?: { [key]: string }
```

Strings of 1 KB or more that repeat across transcripts are stored there once, and `hc-adapt.js` swaps the references for the full text when the report loads. A scraper reading the raw embed bypasses that step, so it has to look up each key in `strtab` itself. Hunting for the map in `state.json` won't help: under hillclimb state schema v2, `strtab` belongs to the embed only and never appears in that file.